**Q: I assumed every Claude model that can think writes up to 128K tokens. Are there exceptions I should special-case?**

There are two. Claude Opus 4.5 and Claude Haiku 4.5 top out at 64K output tokens, half of the 128K that the other thinking models offer, including Claude Opus 4.6, Sonnet 4.6 and Haiku 5.5.

Batching won't lift that cap. The extended output beta raises the maximum in batches for some models, but it isn't available for Opus 4.5 or Haiku 4.5. Remember as well that `max_tokens` covers thinking and text together, so on these two models the reasoning and the answer share the 64K. A job that needs more has to move to a model with a higher maximum.